The end-of-term tool at a coding bootcamp marks a class project "untouched" whenever a removal fails. An instructor opened one such project and found sessions missing.

The tool had misread this 503 from the Claude Compliance API, which carries the error code `deletion_not_run` in `error.details.error_code`:

```text
The delete was not run, and nothing was deleted.
```

That sentence reports on one request only: the call that just failed. With `DELETE /v1/compliance/apps/projects/{project_id}` on a project in the new projects experience, an earlier request for the same project might have deleted some of its sessions, or might already have deleted the project itself.

The tool should label the project's state unknown and check it before reporting anything to instructors. Whether to send the delete again depends on `x-should-retry`: use exponential backoff if the header is `true`, and make no retry if it is `false`.